**To get the second page of federation rules from the Claude API, do I send `page=2`?**

No, `page` is not a page number. The List Federation Rules endpoint (`GET /v1/organizations/federation_rules`, beta organization API) paginates with an opaque cursor, meaning a string that you pass back unchanged without interpreting it. Each response has a `next_page` field, and you send that value as the optional `page` query parameter on the next request.

Leave `page` off the first call. Keep requesting with the latest `next_page` value until it comes back null, which signals that there are no more results. The number of rules per page is set separately by `limit`, from 1 to 100 with a default of 20.